Lucía, a product marketer, has had Claude available in her team's channels for a month. So far she has only tested it with trivia and asked it to reword single sentences, and she has concluded that it doesn't save her much time.

A recommended habit for Claude Tag, the way of working with Claude in channels and threads, is to treat it as a colleague. That means three things. Ask it where you would ask a person. Give it real jobs to finish, the kind you would otherwise do yourself or hand to a teammate. Correct it as it works. For Lucía, that could mean going to the launch channel, tagging Claude, and handing over the launch recap she planned to write on Friday. If the draft emphasizes the wrong feature, she says so, as she would to a coworker.